The request body of `POST /v1/agents` in Claude Managed Agents carries five configuration fields at its top level: `model`, `system`, `tools`, `mcp_servers` and `skills`. They belong to the agent, and they are not top-level fields of `sessions.create()`. A later change to that configuration goes to `POST /v1/agents/{id}`, which updates the existing agent. One exception applies to an agent managed with `ant apply`: edit its file and re-run the command, since an update made outside the files makes the next `ant apply` refuse to run.